Much longer thinking and much longer replies are the price of running Claude Sonnet 5.5 at `xhigh` or `max` effort, so a measured quality improvement should come before adopting either one. A developer who also wants no up-front thinking has to stay at `high` effort or below. The setting that removes it is refused at `xhigh` and `max`:

```json
"thinking": {"type": "between_tools"}
```